**`report.html` and custom views live side by side**

`report.html` is the standard report in a `/claude-api hillclimb` flow directory, and a custom view never takes its place. When a user asks for more than it shows (with the lite report, that might be a chart, the diff on the page, or a dashboard), the addition is built as a separate page next to it. The rules for such pages appear under "Pages beyond `report.html`" in the claude-api skill's report schema. Extra pages are made on request and are not offered unprompted.